The **Claude Tag Admin** permission on the Enterprise plan delegates much of the administration of Claude Tag (Claude in Slack), but these actions remain Owner-only:

* The **Enable Claude Tag in Slack** switch
* The **Allow direct messages** toggle
* The restriction toggle that controls who can use Claude, labeled **Restrict to roles with Claude Tag access** on Enterprise
* Pairing or disconnecting workspaces
* Channel name patterns and the bundles on them
* The **Channels Claude can search** setting